Past buyers who no longer purchase can be identified and approached one at a time with Claude. It spots those lapsed customers and writes each of them an individual draft message meant to win them back, by running the review-reputation, outreach-composer and crm-autopilot skills. The Small Business plugin (Pro, Max, Ultra, Team and Enterprise plans) packages this job as the /reactivate command.